**Q: What's MCP, in the AI sense?**

MCP stands for Model Context Protocol. It is an open standard that defines how large language models (LLMs) communicate with external systems. The protocol gives an LLM a foundation for connecting to outside systems, tools and applications for two purposes: accessing data and taking actions. An AI assistant such as Claude can use it both to pull in information held in another application and to do something in that application. MCP was created at Anthropic and open-sourced in November 2024, and Anthropic describes it as open and widely available across AI apps and assistants.